**How to write an architectural context document before opening Claude Code**

Anthropic's "The Founder's Playbook: Building an AI-Native Startup" advises founders building a minimum viable product (MVP) to define and document architectural decisions with Claude before Claude Code writes a line of production code. Those decisions cover the patterns to follow, the dependencies to avoid, and the tradeoffs being made and why. The guide's exercise runs as follows.

1. Open Claude before opening Claude Code.
2. Describe what you are building: the core problem it solves, the users it serves, and the scale you realistically expect in the next six months.
3. Ask Claude to help define the architectural principles that should govern the MVP build, the dependencies to avoid given your constraints, and the tradeoffs you are consciously accepting at this stage.
4. Save the output as one or more CLAUDE.md markdown files.

CLAUDE.md files are project-level instructions for Claude Code. They hold project-specific context and instructions that the Agent SDK reads automatically when it runs in a directory. The guide describes them as functionally persistent "memory" for a project, and it calls this document the first artifact of the build, the one every subsequent session depends on.

Skipping the step has costs, according to the guide. Without guardrails, each session starts from scratch and Claude Code must infer its own structural assumptions, which yields a functional but structurally incoherent codebase that wastes time and tokens and eventually collapses, forcing a rebuild. The exercise also serves two of the guide's goals for the stage: moving fast without technical debt that compounds, and investing in persistent context from day one. Founders who omit specs, architectural decisions and context files end up re-explaining the codebase every session while AI-generated changes drift from the original vision.